**Default conventions in Claude Enterprise MCP tunnel repair steps**

The MCP tunnel repair steps for Claude Enterprise follow four defaults unless a step says otherwise. Helm commands use `values.yaml` and the name `mcp-tunnel`. Docker Compose commands run in the install's deployment directory. An install with another install name substitutes that name for `mcp-tunnel` in each step and command, including in linked procedures. Argo CD and `kubectl apply` installs, Kustomize included, follow the Helm instructions wherever their own tool has none.